# Briefing: how the commerce-agents reference is structured

The GitHub repository anthropics/commerce-agents holds a reference for shopping and merchant agents. The `/review-commerce-agent` command in its commerce-builder Claude Code plugin measures existing agents against it. These are the structural patterns, with "the role" meaning shopping or merchant.

**Conversation loop.** One model owns each conversation, and procedures are skills. This replaces a router or one agent per domain. See `stream_turn` in the role's `orchestrator.py` and `SkillRegistry` in `commerce_common/skills.py`.

**Rule placement.** A rule sits at the layer that matches how often it applies. A rule needed on most turns does not belong in a skill, and a rule about one tool does not belong in the prompt. The commerce-architecture skill explains this along with the loop.

**Tools.** Instead of thin tools that pass results through, each system gets one method, results are typed, and nothing charges. The code is in the role's `backend.py` and `tools/registry.py`, also under commerce-architecture.

**Request assembly.** The warning signs are system text or tools built per request and no cache reads on turn two. In the reference, static text and tools are built once per process, each turn adds a context message, history is append-only, and there are three cache marks. The commerce-prompt-caching skill points to `commerce_common/prompt_assembly.py`, `build_dynamic_context` in the role's `prompt.py`, and a byte test in `tests/test_role_registries.py`.

**UI.** Components are not parsed out of text. Each has its own tool, is filled on the server, and emits one `ui` event (`commerce_common/presentation.py`, the role's `enrichment.py` and `tools/presentation.py`; commerce-ui-tools skill).

**Sessions.** The principal is bound when the session starts, and state is saved with the session, as in `examples/demo_common/sessions.py`. The pattern it replaces carries a user id in the request and rebuilds state each time.